# Decision guide: which setting blocks which data in Claude Desktop on 3P transfers

Administrators of Claude Desktop on third-party (3P) who allow import (`enabled` under `claudeAiImport`) and export (`exportEnabled`) can still exclude individual kinds of data. Choose the control by the data that you want to exclude.

| To exclude | Do this | Affects |
|---|---|---|
| Uploaded plugins | Set `userPluginUploadsEnabled` to `false` | Import |
| Saved skills | Set `skillCreationEnabled` to `false` | Import |
| Scheduled tasks | Set `scheduledTasksEnabled` to `false` | Import |
| Local MCP servers | Set `isLocalDevMcpEnabled` to `false` | Export and import |
| Memory from a claude.ai data export | Turn off memory for everyone | Import |
| Everything but sessions, their files, and project names and instructions | Set `allowedOrganizationUuids` | Export |

**Plugins, skills, and scheduled tasks.** If you allow them, the imported items stay off until the user turns them on.

**Local MCP servers.** If you allow them, expect incomplete configurations. The app writes no environment variable values into an export, so a server might fail, or run without a limit that a variable held, until the user enters the values.

**claude.ai memory.** In Claude Desktop 20.10192.0 or later, a claude.ai data export can bring the memory that Claude has of the user there. The import wizard's checkbox for it starts out selected if the user signed in to claude.ai to get the export. Claude uses that memory immediately, scheduled task runs included.

**Designs and slide decks.** In the Enterprise Admin Console, a **Design** or **Slides** row that shows **Default** sets no key and excludes nothing from an import. Switch it on, switch it off, and click **Save changes** to set its key to `false`.